**Common matcher patterns for Claude Code hooks**

The hook-development skill in Anthropic's plugin-dev toolkit gives four common patterns for `matcher`, the field that picks which tools a Claude Code hook applies to. Two concern MCP (Model Context Protocol) tools, one covers file operations, and one covers Bash.

```json
// All MCP tools
"matcher": "mcp__.*"

// Specific plugin's MCP tools
"matcher": "mcp__plugin_asana_.*"

// All file operations
"matcher": "Read|Write|Edit"

// Bash commands only
"matcher": "Bash"
```